**Create Workspace with curl on Google Cloud (Anthropic managed)**

Create Workspace, an operation of the Claude API, adds a Workspace to an organization. On Google Cloud (Anthropic managed), a curl call follows this pattern:

```bash
curl https://claude.googleapis.com/v1/projects/$ANTHROPIC_GOOGLE_CLOUD_PROJECT/locations/global/claudeOrganization/invoke/v1/organizations/workspaces \
    -H 'Content-Type: application/json' \
    -H 'anthropic-version: 2026-10-21' \
    -H "Authorization: Bearer $(gcloud auth application-default print-access-token)" \
    -d '{"name": "Workspace Name", "display_color": "#6C5BB9", "tags": {"env": "prod", "team": "platform"}}'
```

The variable `ANTHROPIC_GOOGLE_CLOUD_PROJECT` fills in the Google Cloud project, and the `gcloud` command supplies the access token. The body names the Workspace, sets the optional hex color that represents it in the Anthropic Console, and attaches two tags.